# Worked Example: Is the Deviation GREEN?

Suppose a customer's counsel runs the `/review-contract` skill, from the legal plugin in Anthropic's knowledge-work-plugins repository, on a vendor agreement. Step 5 classifies each deviation from the playbook in three tiers. GREEN means acceptable: the clause aligns with or improves on the standard position, or varies in a minor, commercially reasonable way without materially increasing risk.

**Liability cap.** The playbook standard is 12 months of fees and the contract offers 18. The skill uses this as a GREEN illustration, since it is better for the customer. The amount is only one check. Claude is also told to see whether the cap is mutual, whether it applies per-claim, per-year or in aggregate, and which liabilities are carved out. It checks whether consequential, indirect, special or punitive damages are excluded, whether mutually, and with what carveouts. Common issues here are carveouts that asymmetrically favor the drafter, a carveout for "any breach of Section X" where Section X covers most obligations, no consequential damages exclusion for one party's breaches, and a cap like "fees paid in the prior 3 months" on a low-value contract.

**NDA term.** A mutual term of 2 years against a 3-year standard is shorter but reasonable, another GREEN illustration.

**Governing law.** A well-established commercial jurisdiction close to the preferred one is the third illustration. The review also covers the dispute mechanism (litigation, arbitration, mediation first), venue, arbitration rules and seat, jury and class action waivers, and prevailing party attorney's fees. Listed issues include a remote or unusual venue, drafter-friendly mandatory arbitration, a jury waiver lacking corresponding protections, and no escalation step before formal proceedings.

**Action.** GREEN items are noted for awareness, with no negotiation. Qualified legal professionals should review the analysis before anyone relies on it.